**Zoom Tasks `assignees` scopes**

The `assignees` scopes in Zoom Tasks come in write, read and delete forms. `tasks:write:assignees` goes with "Add assignees to a task", `tasks:read:assignees` with "Get assignees of a task", and `tasks:delete:assignees` with "Remove Assignee from task". Each has a variant ending in `:admin`, such as `tasks:write:assignees:admin`. These pairings are recorded in the granular OAuth scopes reference bundled with the partner-built Zoom plugin for Claude in anthropics/knowledge-work-plugins.